To clone settings between warehouse sites, a logistics developer reads every limit from one workspace, inherited values included, and writes them all to another. The write for the batch group comes back with a 400 error.

The cause is that the list endpoints of Claude Platform's Rate Limits API can return limiter types that can't be set. `enqueued_batch_requests` is one, and sending it to the Set Workspace Rate Limits endpoint returns 400. The copier has to drop such types.

Clearing, done by sending a `value` of `null`, is looser than setting. On any `model_group`, `web_search`, or `batch` group, a request can clear any settable type: `requests_per_minute`, `input_tokens_per_minute`, `output_tokens_per_minute`, `input_tokens_per_minute_cache_aware`, `tokens_per_minute`, `tokens_per_day`, `tool_uses_per_second`, and the fast mode types `fast_itpmca` and `fast_otpm`. The endpoint requires Admin API credentials and is unavailable on Claude Platform on AWS.